On Amazon Bedrock, Claude Code discovers inference profiles automatically when it starts, but an explicit mapping from your settings takes precedence over whatever it finds. The same mapping swaps out the built-in model ID behind the matching `/model` picker entry. If the mapped value is a provider-native string, for instance a Bedrock inference profile ARN or a Microsoft Foundry deployment name, Claude Code passes it along unchanged. The setting holding these mappings is `modelOverrides`.